# Four mistaken beliefs about compaction on Claude Platform

Compaction summarizes older conversation content so that long chats and tasks can continue. Threshold compaction is the automatic kind, started by a token count. These four assumptions about it are wrong.

**"Claude compacts my conversation without being asked."** That holds for Managed Agents, where compaction is always on and compacts the session's conversation history to fit the context window. The Messages API works the other way: nothing is compacted at a threshold until the request opts in with a `compact_20260112` edit in `context_management.edits`.

**"It is generally available on every model."** Threshold compaction is in beta and covers select models. Messages API calls must carry the `compact-2026-01-12` beta header.

**"Zero data retention eligibility and HIPAA eligibility go together."** The two statuses differ for this feature. Threshold compaction is eligible for zero data retention, with restrictions that apply to Covered Models. It is not HIPAA eligible.

**"A small Haiku model can do the summarizing for my larger model."** Two separate facts rule this out. First, the summary always comes from the model specified in the request, so a Claude Sonnet 5.6 request is summarized by Claude Sonnet 5.6 and no cheaper substitute can be named. Second, the Haiku versions are not listed alike. Claude Haiku 5.5 is the only Haiku model listed for Messages API threshold compaction. Claude Haiku 4.5 shows up solely in the Managed Agents lists, on the Claude API, Claude Platform on AWS and Claude Models on Google Cloud (Anthropic managed).